**Can someone show me a starter policy for Claude Code that denies curl and secret files and turns off bypass mode for the whole org?**

On a Claude for Teams or Claude for Enterprise plan, an Owner can enter this JSON as server-managed settings in the claude.ai console:

```json
{
  "permissions": {
    "deny": [
      "Bash(curl *)",
      "Read(./.env)",
      "Read(./.env.*)",
      "Read(./secrets/**)"
    ],
    "disableBypassPermissionsMode": "disable"
  },
  "allowManagedPermissionRulesOnly": true
}
```

The `deny` array enforces the permission deny list. Setting `disableBypassPermissionsMode` to `"disable"` turns off `bypassPermissions` mode, and `allowManagedPermissionRulesOnly` limits which permission rules from developers' settings apply.

Know the gaps before relying on it. `Bash(curl *)` misses `sh -c 'curl …'`, and with the `Read` rules alone, scripts and MCP servers can still open the denied files.